**Does my whole directory path get sent when I upload an opened file?**

*I open `/path/to/file.json` with `os.Open()` and put the result straight into the upload params of the Anthropic Go SDK. I assumed the API receives the entire path as the name.*

It receives only the final piece. A file returned by `os.Open()` has a `Name()` method, which the SDK uses for the multipart file name, keeping just what follows the last `/`. Here that is `file.json`:

```go
file, err := os.Open("/path/to/file.json")
if err != nil {
	panic(err)
}
defer file.Close()
fileMetadata, err := client.Files.Upload(context.TODO(), anthropic.FileUploadParams{
	File: file,
})
```

To send a different name, wrap the file as `anthropic.File(file, "custom-name.json", "application/json")`, which sets the content type as well.